**Distributing an MCP server inside a Claude plugin**

A Claude plugin can bundle an MCP server with the skills that teach Claude to use it, so people install both together. The server is the piece that reaches the developer's product: the plugin's `.mcp.json` points at the server that the developer builds and hosts. Shipping inside a plugin is one of three ways people add a server to Claude as a connector, next to custom connectors and the directory.